**The MeisterTask MCP server**

The MeisterTask MCP server is the component that connects a user's MeisterTask workspace to their AI assistant. MeisterTask is a work management platform with a listing in the Claude marketplace. Authorization comes first: the listing introduces the assistant's abilities with the words "Once authorized," so actions such as planning projects, searching work, and editing Notes become available after the assistant has been authorized.